# Accept or reject? Three grants at one token endpoint

An authorization server lists `https://auth.example.com` as its issuer in its metadata and protects `https://mcp.example.com/mcp`. It accepts workload authorization grants, the short-lived JWTs that Anthropic signs for agents in Claude Managed Agents (beta, available by request). It has stored one customer issuer, the Anthropic URL that identifies a customer organization: `https://identity.anthropic.com/issuers/iss_abcdefghijklmnopqrstuv`.

## Grant A

```json
{
  "iss": "https://identity.anthropic.com/issuers/iss_abcdefghijklmnopqrstuv",
  "tenant": "iss_abcdefghijklmnopqrstuv",
  "aud": ["https://auth.example.com"]
}
```

**Verdict: continue.** Anthropic sets both `iss` and `tenant`; the second repeats the opaque ID that ends the first. `aud` has the expected shape, an array whose single item is the server's issuer URL as written in its metadata. The signature, type, time, resource, caller, scope and replay checks must still pass, as must the `aud_tenant` check if the server uses that claim.

## Grant B

Its `iss` begins with `https://identity.anthropic.com/issuers/` but ends in an ID that the server never stored.

**Verdict: reject, and download nothing.** A familiar prefix isn't an exact match. Signing keys are fetched only after `iss` matches a stored customer issuer.

## Grant C

It matches Grant A except for `"aud": ["https://mcp.example.com/mcp"]`.

**Verdict: reject.** That URL belongs in the `resource` parameter of the token request. The grant's audience must be the authorization server's issuer. `aud` is the one claim whose value originates in the server's own metadata; Anthropic or the customer sets all the others.

## What the rejected requests receive

The server needs no special error format for Claude Managed Agents. A failed check gets a standard OAuth error, such as `invalid_grant` or `invalid_scope`.